**How can I tell that a tool call needs my approval in a Managed Agents session with async tools, and how do I give it?**

Check `evaluated_permission` on the call's event. If it equals `ask`, the call is waiting for your decision. In Claude Managed Agents (beta, header `managed-agents-2026-04-01`), this applies to three event types: `agent.tool_use`, `agent.mcp_tool_use` and `agent.custom_tool_use`. Java and PHP name the field `evaluatedPermission`, and C# and Go name it `EvaluatedPermission`.

Review the call, then send a `user.tool_confirmation` event carrying your decision. Don't stop reading the event stream during the review. Async tools let the agent continue its other work while calls are open, so more events can come in while this one waits.